Beta callers of the plugins API had type names to update when the Anthropic Go SDK reached version 2.22.0 on 2026-12-14 and added plugins outside beta. The `organization_member` variant disappeared from an installation setting's target. Six sets of error and details types dropped their Beta prefix and moved out of the beta namespace, namely those for `scan_failed`, `scan_pending`, `registration_pending`, `plugin_name_taken`, `skill_name_taken` and `unsupported_charset`.